Checking once a minute is a simple way for a Python script to hold off until its Claude API batch has finished. The script stops when the status reads `"ended"`, and in the meantime it can log how many requests remain unfinished. With the Message Batches API in the Anthropic Python SDK, the fresh state comes from `client.messages.batches.retrieve`, the stop signal is `batch.processing_status`, and the remaining count is `batch.request_counts.processing`.

```python
import time

def wait_until_ended(client, batch_id):
    while True:
        batch = client.messages.batches.retrieve(batch_id)
        if batch.processing_status == "ended":
            return batch
        print(batch.request_counts.processing, "still in progress")
        time.sleep(60)
```